A dropdown that shows Claude Opus 4.5 and Claude Opus 4.6 under one heading needs a value the two models share. The Claude Models API began supplying one on October 1, 2026, when both reported `opus`, which removed the need to split ID strings. Models that belong to no model line returned `null` instead. The value came back from `GET /v1/models` and `GET /v1/models/{model_id}` in a field named `line`.